**Odd one: `ant profile list` in my everyday editor terminal shows the asterisk on `admin`, though I did the admin sign-in in a different window. Should I worry?**

Yes, treat it as a real risk until you switch back. Running `ant auth login --profile admin --admin` makes `admin` the active profile of Anthropic's `ant` CLI, meaning the one used by any command that names no profile. Your other shells use it too.

Clients in those shells that use the active profile, such as the `ant` CLI, can run as an admin, and an admin sign-in can make changes across your organization. When the admin work is finished, return to the profile that was active before. If that was `default`:

```bash
ant profile activate default
```